Rejoining a Zoom meeting after a drop reuses what the bot already holds: `cachedMeetingNumber`, `cachedPassword`, `cachedOBFToken` and `cachedBotName`, all handed to `joinMeetingWithRetry`. One value may need replacing. An expired OBF ("on behalf of") token calls for a new token from the REST API beforehand, and the sample code marks this only with a TODO comment, so it is not implemented. A failed rejoin ends with:

```cpp
cleanup();
notifyFailure("Reconnection failed");
```

The Zoom plugin's Meeting SDK Bot (Linux) guide in anthropics/knowledge-work-plugins puts this logic in `attemptRejoin()`.